Explicit error handling in an Agent Skill script on Claude Platform means that each expected exception gets its own fallback. This Python function wraps a file read in `try`:

```python
def process_file(path):
    """Process a file, creating it if it doesn't exist."""
    try:
        with open(path) as f:
            return f.read()
    except FileNotFoundError:
        print(f"File {path} not found, creating default")
        with open(path, "w") as f:
            f.write("")
        return ""
    except PermissionError:
        print(f"Cannot access {path}, using default")
        return ""
```

A missing file is created empty, while an inaccessible file is left alone. Both branches print a message and return `""` instead of failing.